Typed data classes are the house style at a brewery-management software vendor, so a developer there needs the complete set of fields before writing code that registers where Claude trace data should go. He has clicked around the API docs without finding the field list, and he does not want to guess names.

What he is registering is a telemetry destination, the delivery target for Claude Platform's OpenTelemetry API tracing. Its API reference is filed under the beta organization section of the API docs, as the `beta/organization` part of the path shows. It describes every request field as well as the response fields, among them `state` and `delivery_health`.

```bash
curl https://platform.claude.com/docs/en/api/beta/organization/telemetry_destinations.md
```

That command returns the page as Markdown, ready to sit beside his editor while he defines the types.